`/math-proof:siege` is the command for the siege skill in the math-proof plugin for Claude Code, which works on one hard mathematics problem in rounds of judge and worker sub-agents. Its usage line is:

```
/math-proof:siege [NAME=value …] <problem statement, or the path of a file holding it>
```

Optional settings come first, and the problem follows, either written out or as a file path. When a run has stopped, giving its original line again in the same directory resumes it.